**Q: Syntax for having the Claude API clear old thinking and tool results from a long conversation? Python SDK.**

That feature is context editing, and it is a beta, so it goes through `client.beta.messages.create` with a beta flag. The Claude Cookbook's cost optimization notebook (August 9, 2026) enables it like this, where `SONNET`, `TOOLS` and `messages` are its model, tool list and conversation:

```python
r = client.beta.messages.create(
    model=SONNET,
    max_tokens=4096,
    tools=TOOLS,
    messages=messages,
    betas=["context-management-2025-06-27"],
    context_management={"edits": [
        {"type": "clear_thinking_20251015"},
        {"type": "clear_tool_uses_20250919"},
    ]},
)
```

With default settings, neither edit changed a request in that notebook. Tool clearing triggers at 100K tokens by default, far above the loop's ~15K peak, and thinking clearing keeps all prior thinking by default on the notebook's Sonnet model.